**Haiku subagent: measured result in the Claude Cookbook**

A subagent is a nested Claude API messages loop with its own context. In the Claude Cookbook cost optimization example published August 9, 2026, a Haiku subagent ran an insurance precedents lookup once and peaked at 117,248 input tokens. The orchestrator received only its one-line extract and processed three claims with context topping out at 17,946 tokens. Subagent and orchestrator together cost $0.3978, which the example reported as 78% cheaper than the unmanaged agent loop.